A mechanical engineer at a pump maker wants a batch of design variations on a housing, and she would like to learn whether her CAD file can handle the changes before the batch is underway. The design-space-explore skill in Anthropic's Claude for Manufacturing plugin addresses this with a step called the parametric check, which runs before any variants are generated, not after.

The order matters because everything else in the skill assumes that the CAD model can actually do what is about to be asked of it. The parametric check is the step that finds out. For each parameter she names, the skill tells Claude to confirm that it exists as a real model parameter and to test whether changing it regenerates the geometry that depends on it. Claude is also told to check once whether the model references geometry in another document.